**Live streaming from a Zoom Video SDK web session**

Beginning a live stream in the Zoom Video SDK for Web needs two arguments, a `url` and a `key`, passed to `startLiveStream(url, key)`. Ending it needs none: `stopLiveStream()` is called with empty parentheses. The Zoom plugin's web API reference gives `ExecutedResult` as the return type in both cases and assigns the pair to one of the Level 2 feature clients, `LiveStreamClient`.

```typescript
// liveStreamClient is a LiveStreamClient
liveStreamClient.startLiveStream(url, key);
liveStreamClient.stopLiveStream();
```